Not every result block has to share one user message when Claude requests several slow custom tools in a single turn. A call that keeps running can deliver its subsequent `tool_result` blocks in messages further along the conversation. The relaxation is partial, though: the opening block for every call in the turn must still be returned together in one user message. The Claude API feature that works this way is async tools, which is optional.